About 10 minutes is the default interval at which an open Claude Desktop app looks for new settings, so an administrator's saved change is noticed even when users leave the app running all day. Waking the device triggers a check as well, and launching the app always picks up changes. This schedule applies to Claude Desktop 3P deployments managed through the Enterprise Admin Console, the browser-based console that Anthropic hosts.